# Worked Example: A Product Photo in the Cloudinary Plugin for Claude

The Cloudinary plugin, found in the Claude plugin marketplace on claude.com, puts Cloudinary's media management platform inside Claude. Images and videos can be uploaded, organized, transformed and optimized in natural conversation, and the user stays in the chat throughout. This example strings together three of the sample requests from the plugin's listing, for a user who has one product photo.

**Getting the photo into Cloudinary.** The user begins with the listing's upload request: "Upload this image to my Cloudinary account".

**Asking for advice.** Next comes a request for analysis: "Analyze this product photo and suggest optimizations".

**Producing a cropped version.** The third request is "Generate a transformation URL that crops to 400x300 with face detection and auto quality". It specifies three things in plain words: a crop to 400x300, face detection, and auto quality. Turning such a description into a URL is the purpose of the plugin's transformations skill, which takes natural language, builds a Cloudinary delivery URL from it, and validates that URL.

**Going further.** Cropping and quality are only part of what the transformations skill supports. Its range includes resize and crop modes, format and quality optimization, and effects such as background removal and generative fill. It also handles video trimming, overlays, and more, so it applies to video as well as to still images like the photo in this example.